**Q: Can I rely on an unpinned plugin always serving the newest API upload? If it ever doesn't, can I force it?**

It normally does, with a rare exception. In the Claude Enterprise Plugins API, an upload to an unpinned plugin can be stored without being served. This can happen while a version saved in claude.ai waits for its content scan.

You can make the new version the served one by setting `served_version_id` (Anthropic Python SDK, `write:plugins` scope):

```python
client = anthropic.Anthropic()

plugin = client.organization.plugins.update(
    "plugin_01Hq3vX8kZcN2mB7pR4tY9wL",
    served_version_id="pluginver_01Jd5sK2nQ8wE4rT6yU1iO3p",
)
```

Consider the side effect first: this call also pins the plugin to that version. Later uploads then stop being served automatically, and a pinned plugin cannot be unpinned through the API or in claude.ai. When content scanning is on, the version you choose must be one that members can be served.